Someone filling stockings for a whole family needs ideas that fit each person and a plan that avoids running between many stores. Describing the recipients to Claude covers both needs. Given details such as a 9-year-old who loves art projects and her pet hamster, or a constraint such as "diabetic so no candy," Claude writes a shopping list sorted person by person. Each suggested product comes with an explanation of why it was picked, and the list includes a strategy for the store run that minimizes trips.